**Q: Mac fleet, Claude for Government. Where do Claude Code's managed settings go?**

macOS gives you two choices, and each device should use one of them. The first is a file placed at this path:

```text
/Library/Application Support/ClaudeCode/managed-settings.json
```

The second is a configuration profile for the `com.anthropic.claudecode` managed preferences domain. The profile sets the same top-level keys as the JSON file, such as `forceLoginMethod`, `forceLoginGatewayUrl`, and `env`, and it expresses `env` as a dictionary of strings.

Either route points the Claude Code command-line tool at your agency's Claude for Government gateway sign-in. Claude Code is in early access in Claude for Government, and this setup requires version 2.1.336 or later.